When a polling job for the Safety Cases API (beta, in Anthropic's Compliance API) gets a 400 error on a request that includes `page`, check whether it reused a pagination value from an earlier run. Such a value belongs to a single list result, and it's rejected once the filters or the sort order change, for example after the job advances its `updated_at[gte]` timestamp. Start each run with a fresh list request and discard the old value. The field that must not be kept between runs is `next_page`.